**From calling the model repeatedly to listening for events**

Code that once drove an agent turn by turn shrinks to two actions on Claude Managed Agents (beta): open a session, then read what it emits. From a terminal, that means `ant beta:sessions create` followed by `ant beta:sessions:events stream`. With curl, send `POST /v1/sessions` and then `GET /v1/sessions/{session_id}/events/stream`. Python developers call `client.beta.sessions.create()` and `client.beta.sessions.events.stream()`. Hold production traffic back until a test session has exercised the new path.